**Showing only the last 4 digits to a co-browsing agent**

Revealing just the final four characters of a field takes custom code, because the Zoom Cobrowse SDK has no native support for it, according to the partner-built Zoom plugin in Anthropic's knowledge-work-plugins GitHub repository. One sample expression replaces every earlier character with an asterisk:

```javascript
'*'.repeat(value.length - 4) + value.slice(-4)
```

Account numbers and phone numbers (with the area code shown) are the suggested uses. The plugin's Form Completion Assistant use case lists this approach as its second privacy pattern, partial masking.